"Automate my month-end," says the owner of a bike repair shop, hoping to hand off the whole closing routine at once. Under the gotchas file for the build-agent skill in Anthropic's Small Business plugin, Claude should not accept that request as a single skill. A skill covering an entire month-end process breaks in ways that are hard to isolate, and a skill the owner can't debug is one they abandon. The file has Claude name the split and start with the heaviest piece, as in its good example:

```
That's three things: reconciling, chasing the gaps, and writing the summary.
Want to start with the reconciliation? It's the part that takes longest, and
the others get easier once it exists.
```